**Timeline: one Safety Case from arrival to response**

This example follows case `rvc_01Hq3Zt8KpWv5NcR2yLbXs7D` under Enterprise Frontier Safeguards (beta), with a Case bucket on Amazon S3. A Safety Case asks a team to investigate messages within 7 calendar days.

**23 November, 18:42:07 UTC.** The case arrives with `policy_categories` of `["cyber"]`. Its `object_key` points to a Transcript, which shows the prompt as `request` and Claude's reply as `response` in Messages API format. The reviewer keeps in mind that `response` can be `null`, that thinking blocks are removed and MCP server tokens redacted, and that images or documents may be placeholders.

**27 November, 18:00:00 UTC.** No response has been written, and a Safety Notice appears with `kind.type` set to `response_requested`. It states that Anthropic has found no valid response to the case in `case_ids`, asks for the file before `respond_by`, and says to ignore the notice if a valid file was written in the last hour. This kind is answered by writing the response file. A `question` would have gone to the Anthropic account team instead, and the third kind is `warning`. Here `respond_by` is `2026-11-30T18:42:07Z`. That field can be `null`, and no value in it lengthens the 7 days.

**28 November.** The reviewer confirms the problem and responds by file instead of through the Safety Cases API:

```json
{
  "schema_version": 1,
  "case_id": "rvc_01Hq3Zt8KpWv5NcR2yLbXs7D",
  "submitted_at": "2026-11-28T10:00:00Z",
  "determination": "violation",
  "policy_categories": ["cyber"]
}
```

`cyber` comes from the case's own list, and `other` is the choice when nothing there fits. One to four values are accepted, without repeats. The file goes to `review-responses/rvc_01Hq3Zt8KpWv5NcR2yLbXs7D.json`, so that its name matches `case_id`. On Google Cloud Storage, an `<organization ID>/` folder precedes that path.